**Q: The email with our Claude organization export just arrived on a laptop where I'm logged out of Claude. Is the link enough by itself to get the file?**

The link alone won't do it. To download an organization data export from the emailed link, the Primary Owner has to be signed in to their Claude account. This applies on both Team and Enterprise plans.

Sign in to Claude on that laptop first, then open the link from the email. The order is worth getting right because the link may work only once, and it expires 24 hours after creation. If it ends up not opening, repeat the export from Organization settings > Data and privacy to get a new link.